The alts-brief skill in Anthropic's Claude for Financial Advisors plugin gathers its data in two parallel steps: Step 1 pulls the alternative-investments book, and Step 2 pulls the liquid book and the IPS (investment policy statement) picture. The steps read different systems and share no state, so one missing data source degrades only its own part of the brief. Before starting, Claude is told to let the advisor know what it is gathering and why, so that a slow multi-source pull does not look like a silent hang.